Getting IDs out of Terraform is the step between creating Claude Managed Agents resources and starting a session with them. A session needs to know which agent to use and which environment its tools run in. With the beta Anthropic Terraform provider, an agent resource labeled `assistant` has its ID at `anthropic_beta_agent.assistant.id`, and an environment labeled `sandbox` has its ID at `anthropic_beta_environment.sandbox.id`. The provider's quickstart publishes the first through an output called `agent_id` and the second through one called `environment_id`.